Mei packaged a Claude Code plugin with a set of highly repetitive sample logs. The zip is only 4 MiB and downloads fine, yet the install fails. Unpacked, the contents come to 300 MiB.

Claude Code applies extraction limits after it downloads a zip from an `archive` plugin source, and exceeding any one of them fails the install:

* **Entries**: 100,000 files and directories
* **File size**: 512 MiB uncompressed for any single file
* **Total size**: 1 GiB uncompressed
* **Compression ratio**: uncompressed content 50 times the zip's size

Mei's contents are 75 times the size of the zip, which breaks the compression ratio limit even though 300 MiB is well under 1 GiB. She needs to trim the logs until the uncompressed content stays within 50 times the zip's size.